Session events from an audio-mastering service look unfamiliar after a migration. The developer expected the agent to write a script that launches the processing jobs, but sees the agent making the calls one by one.

Nothing is broken. The service moved to a self-hosted Claude Managed Agents server, and its agent has async tools. On a self-hosted server, such an agent calls async tools directly: it makes each call itself instead of writing a script. Any monitoring code that looks for a script needs updating.

The developer should also check where the server sends its model calls. If it uses a model gateway, or Amazon Bedrock in AWS GovCloud, create sessions without async tools.